A JWT claim that holds a number, a boolean, a list, a map or a value buried in a nested object cannot be checked by the `claims` matcher in Workload Identity Federation on Claude Platform. Such claims call for an expression in Common Expression Language (CEL), placed in the federation rule's `condition` matcher. The flexibility carries a risk, since a loosely written expression admits more tokens than planned and widens access accordingly. For constraints that a static matcher can state, the static matcher is the preferred choice over `condition`.